Prompt caching belongs at the front of a Claude API cost effort. It is classed as a free win, the term for a lever that lowers what a project pays while output quality holds steady, and free wins are applied before tradeoffs such as effort or model choice. Caching is also not a temporary measure: once it is enabled, it should stay on permanently.